**Q: Our organization has contracted rates, so I assumed the dollar figures in Claude Code's `/cost` can only ever show list price and will always be wrong for us. Is there a fix?**

There is. Claude Code 2.1.243 (August 25, 2026) added `modelPricing`, which makes cost figures use an organization's contracted per-model rates and discount multiplier instead of list price. It affects three places: the `/cost` command, the status line, and the cost figures in telemetry.

`modelPricing` is a managed setting, meaning it belongs to the settings that your organization's administrator manages. If you are not the administrator, ask whoever maintains your managed settings to set it with your contracted rates and discount multiplier.